**Starting a third-party OAuth flow from an MCP server**

Suppose an MCP server must reach a user's GitHub repositories and needs the user to approve that on GitHub's own authorization page. The server hands the client the authorization address, an identifier and a short explanation:

```json
{"jsonrpc": "2.0", "id": 3, "method": "elicitation/create", "params": {"mode": "url", "elicitationId": "550e8400-e29b-41d4-a716-446655440000", "url": "https://github.com/login/oauth/authorize?client_id=abc123&state=xyz789&scope=repo", "message": "Please authorize access to your GitHub repositories to continue."}}
```

That message is a URL mode `elicitation/create` request, defined in Model Context Protocol proposal SEP-1036, created 2025-07-22. Because the SEP is a historical record, authoritative requirements come from the current specification.